Tomás is turning his personal workflow into a write-up for anthropics/claude-code-playground, the Anthropic DevRel team's GitHub repository of Claude Code setups, skills and demos. His draft still calls a model by a name used inside the company and links to a team chat thread. He needs to know what can stay.

The repository's `CLAUDE.md`, its instructions for Claude, allows references to publicly available models only, and only by their public names. It says never to add:

- internal codenames
- go-links
- internal hostnames
- Slack links
- internal document links
- customer data
- internal metrics

The file opens by stating that the repository is destined to be public. Tomás removes the Slack link and the codename. If the model is publicly available he uses its public name, and if it is not, he leaves the reference out.